Consider a Claude Managed Agents (beta) session whose model calls took in 5,000 uncached tokens, read 20,000 from the prompt cache, created 2,000 tokens of 5-minute cache, and produced 3,200 tokens of output. Its `usage` puts the 5,000 in `input_tokens`, which leaves cached input out, and the 20,000 in `cache_read_input_tokens`. The 3,200 goes to `output_tokens`. The 2,000 appears under `cache_creation` as `ephemeral_5m_input_tokens`, beside `ephemeral_1h_input_tokens` for the 1-hour lifetime.